**A session budget in Claude Managed Agents is a token allowance that warns me when I get close, right?**

Both halves of that need correcting. A session budget is set on money spent, so it is a dollar limit and not a token count. It is also a hard cap, not an advisory threshold. Its scope is the session: it limits what that particular Claude Managed Agents session can spend.

Watch the unit when you enter the amount, because it is expressed in cents. A value of "500" means $5, and a $20 cap is "2000". Someone who types "20" intending twenty dollars has capped the session at twenty cents.